**`subject_prefix` as an exact pin**

`subject_prefix` in an Anthropic federation rule is compared with the `sub` claim of the identity token, and Okta sets `sub` to the Client ID for a service app using `client_credentials`. To lock a Workload Identity Federation rule for the Claude API to a single Okta service app, enter the whole Client ID and leave off any trailing `*`.

```json
"match": {
  "subject_prefix": "0oa1b2c3d4e5f6g7h8i9",
  "audience": "https://api.anthropic.com"
}
```